PIA house style, DSAR process and Privacy policy commitments are three sections of the practice profile in the privacy-legal plugin from Anthropic's claude-for-legal repository. The privacy impact assessment (PIA) house style covers section order, risk scoring, stakeholder framing and when data protection impact assessment (DPIA) triggers apply. The data subject access request (DSAR) process covers verification, statutory timelines per regime, exemption application and template response structure. Privacy policy commitments are the ones that the user's privacy notice has made, and `/policy-monitor` watches practice against them.